An appliance maker needs a troubleshooting page and a quick-start card drawn from one dishwasher manual, and nobody needs them today. Prompt caching inside the Message Batches API fits: the batch runs asynchronously, and the shared manual is marked for reuse.

In the Python SDK, every request gets an identical `system` list whose large text block carries `cache_control`, and only the user message differs. This example uses Claude Opus 5.6:

```python
import anthropic
from anthropic.types.message_create_params import MessageCreateParamsNonStreaming
from anthropic.types.messages.batch_create_params import Request

client = anthropic.Anthropic()

system = [
    {"type": "text", "text": "You write product help content.\n"},
    {
        "type": "text",
        "text": "<the entire dishwasher manual>",
        "cache_control": {"type": "ephemeral"},
    },
]
tasks = {
    "troubleshooting": "Write a troubleshooting page.",
    "quick-start": "Write a quick-start card.",
}

message_batch = client.messages.batches.create(
    requests=[
        Request(
            custom_id=custom_id,
            params=MessageCreateParamsNonStreaming(
                model="claude-opus-5-6",
                max_tokens=1024,
                system=system,
                messages=[{"role": "user", "content": task}],
            ),
        )
        for custom_id, task in tasks.items()
    ]
)
```

The two imported types come from different modules, as shown. This layout increases the likelihood of cache hits, which remain best-effort in batches.